`client.Organization.Plugins.New` and `client.Organization.Plugins.Update` create and change an organization's plugins in the Anthropic Go SDK. `New` accepts an `anthropic.OrganizationPluginNewParams` body and sends POST /v1/organizations/plugins. `Update` accepts a plugin ID string plus an `anthropic.OrganizationPluginUpdateParams` body and sends POST /v1/organizations/plugins/{plugin_id}. Each of the two returns `*anthropic.Plugin` and an error.

```go
client.Organization.Plugins.New(ctx context.Context, body anthropic.OrganizationPluginNewParams) (*anthropic.Plugin, error)
client.Organization.Plugins.Update(ctx context.Context, pluginID string, body anthropic.OrganizationPluginUpdateParams) (*anthropic.Plugin, error)
```